**`browserExternalPageTools`**

`browserExternalPageTools` is a Claude Code managed setting that, when set to `"disabled"`, stops Claude from using its tools to read or act on external pages in the Claude desktop app's Browser pane. People in the organization can still open external sites themselves. Local dev server previews in the Code tab also keep working with Claude's tools. The desktop app reads the key, and the terminal CLI ignores it.